Lena's coding agent reads a file from an instruction pack on an MCP server, and the file's checksum no longer matches what her host recorded earlier. Her current fix downloads the server's whole catalog again to update that one record.

The method for this is `skills/get`, from SEP-2640, the MCP Skills Extension proposal created 2026-04-23. It returns the entry of a single skill (a directory with a `SKILL.md`) by URI, and it exists for two cases. One is refreshing a single entry, typically after a digest mismatch like hers, without enumerating the catalog again. The other is obtaining the entry of a skill that a partial `skills/list` result left out.

Lena should not call it for every listed skill as a routine second step. An entry returned by `skills/list` is already complete, and `skills/get` is never needed to finish it.